When Bedrock is used, no Anthropic API key is needed; otherwise it is stored as `claude-code/{env}/anthropic-api-key`. For GitHub, an organization-specific personal access token can optionally be kept in `claude-code/{env}/github-token-{org}`, with `claude-code/{env}/github-token` as the default fallback. Here `{env}` is the environment name, `reinvent` by default. The agent of the archived Long-Horizon Coding Agent Demo fetches these entries from AWS Secrets Manager while it runs.